Anthropic's description of the webinar "Claude in Microsoft Foundry: control the cost, prove the value," scheduled for November 12, 2026, opens with a claim about adoption. It says that use of Claude in Microsoft Foundry is moving from pilots to production across entire organizations. It adds that leaders have three questions: who is using Claude, what it costs, and how it is paying off.